**Self-hosted Claude Managed Agents: model provider and access**

In self-hosted Claude Managed Agents, an organization runs the whole Managed Agents service on its own infrastructure. The server sends model requests to the provider that the organization chooses, and that provider is Anthropic by default. To request access to the offering, which launched November 12, 2026, an organization contacts its Anthropic account team.